**Opening your own span before calling Claude from PHP**

Before an Anthropic PHP SDK call can be recorded inside one of your service's OpenTelemetry spans, that span must exist and be active. Three lines prepare it: fetch a tracer named after the service, build and start a span named after the task, and activate it, keeping the returned scope in `$scope`. The tracer comes from the globally registered provider, reached through the class `OpenTelemetry\API\Globals`.

```php
use OpenTelemetry\API\Globals;

$tracer = Globals::tracerProvider()->getTracer('my-service');
$span = $tracer->spanBuilder('summarize_issues')->startSpan();
$scope = $span->activate();
// Call the Anthropic PHP SDK here.
```